**Our leadership team filled in the readiness matrix from Anthropic's enterprise AI guide and landed at 35. What does the guide suggest we do with that?**

A total of 35 falls in the top band. The scoring guide for the readiness matrix in Anthropic's Enterprise AI Transformation Guide classes 30-48 points as High Readiness. Its advice for organizations in that band is to launch a comprehensive transformation with multiple pilots across functions. The total comes from eight dimensions, each scored from 1 to 6, so 48 is the maximum. Below 30, the guide recommends a smaller start: 3-5 strategic pilots for 16-29 points, and 1-2 narrow pilots for 8-15 points once executive sponsorship and governance are in place.